An admin who wants colleagues' decks and designs in Claude Desktop on third-party (3P) to draw on the company's colors, type, logos, and rules can distribute that folder, known as a design system, to the organization in the form of a plugin. Admin sharing is not the only option. A user with a design system of their own can add it personally, and the place for that is Settings > Design systems.